**Sorting by `event.sequence` scrambles my Cowork session timeline**

*Q: I order Cowork OpenTelemetry events by `event.sequence`, assuming it always increases within a session. Now I see repeats and values going backward. Bug?*

No, the counter isn't designed as a session-wide ordering. Sort by `event.timestamp` first, and use `event.sequence` only to order events that share a timestamp.

A Cowork session can stop running between prompts, for instance when a task sits idle or Claude Desktop restarts. On resuming, it keeps its `session.id`, but `event.sequence` starts over. A later event in the same session can therefore carry a lower value than an earlier one, or repeat a value.